A stopwatch is how the developer of a genealogy research assistant has been judging whether the morning priming call pays off, and the timings are too noisy to tell. The assistant runs on a Claude 4.6 model with extended thinking (`thinking.type: "enabled"`), a setting accepted only on Claude 4.6 and earlier models and Claude Mythos Preview.

The Claude API offers a direct signal. The priming call is a `max_tokens: 0` prompt cache pre-warm, which has to omit extended thinking because the combination is rejected. It cannot match real traffic, and its benefit depends on where the model renders the thinking configuration, which is not documented per model.

To measure it, send the warm-up, then inspect `cache_read_input_tokens` on the first real request that follows, within the TTL (5 minutes by default). The warm-up's own `cache_creation_input_tokens` shows only that an entry was written.